A hobbyist who builds tabletop game terrain wants to try looking at three-dimensional shapes while working with Claude, rather than reading descriptions of them. She goes looking for an add-on that can draw scenes and models she can interact with.

The Claude marketplace lists a plugin for this purpose called Three.js 3D Viewer, found at claude.com/marketplace/plugins/threejs-3d-viewer. Its listing describes it as a "Demo 3D viewer that renders interactive 3D scenes and models using Three.js." Three.js is a JavaScript library for drawing 3D graphics in a web browser.

The word "demo" is part of how the plugin is presented, so she knows she is getting a demonstration viewer. To get it, she opens the listing page and uses the "Add to Claude" link, which opens in a new tab.